A custom IAM policy that allows only `aws-external-anthropic` actions is incomplete for configuring Enterprise Frontier Safeguards, a beta offering, on Claude Platform on AWS. The principal doing the setup must also hold a pair of permissions from AWS STS. Principals with `AnthropicFullAccess` already have the pair, while authors of their own policy have to add `sts:TagGetWebIdentityToken` together with `sts:GetWebIdentityToken`.